**Intermittent 404s when users type fast in a streamed chat**

*Our chat UI streams Claude's replies over a message thread. If someone submits a follow-up while text is still appearing, we sometimes get a 404. What's going on?*

The follow-up is probably going out while the previous response is still generating. With message threads (beta on the Claude API, header `message-threads-2026-08-12`), a streamed response reveals its `id` early, in the `message_start` event. Having the `id` doesn't make it ready to continue from, and a continue request sent at that point can return a 404 error.

Record the `id` at `message_start`, hold the user's follow-up in a queue, and send it with that `id` as `previous_message_id` once the `message_stop` event has arrived.